Care sheets for an aquarium shop's advice bot begin with a pasted header: author, revision date, tank category. The developer added it so Claude would know the background, but that header now sits in the same text that customers see quoted as evidence.

The `document` block used for citations on the Claude API has separate places for this. Text inside `source` can be cited. The `title` field names the document, and the `context` field carries information about it; both are optional, reach the model, and are not cited from.

```json
{
  "type": "document",
  "source": {
    "type": "text",
    "media_type": "text/plain",
    "data": "Neon tetras prefer to live in groups."
  },
  "title": "Neon Tetra Care Sheet",
  "context": "Freshwater category, revised by store staff in March.",
  "citations": { "enabled": true }
}
```

Because `title` is limited in length, metadata belongs in `context`, as text or stringified JSON.